**A tutorial says the Python tool runner can compact the conversation on my machine if I pass `compaction_control`. Is that still how it works in `anthropic` 1.x?**

The tutorial describes 0.x. The `anthropic` Python SDK 1.x removed client-side compaction, which was the `compaction_control` argument of `client.beta.messages.tool_runner()`. A call like this one breaks after the upgrade:

```python
runner = client.beta.messages.tool_runner(..., compaction_control={"enabled": True, "context_token_threshold": 100_000})
```

Server-side compaction takes its place. You request it with the `compact-2026-01-12` beta and a `context_management` edit, whose trigger value must be at least 50,000:

```python
runner = client.beta.messages.tool_runner(
    ...,
    betas=["compact-2026-01-12"],
    context_management={"edits": [{"type": "compact_20260112", "trigger": {"type": "input_tokens", "value": 100_000}}]},
)
```